At a team training day, Omar runs several breakout agents from Anthropic's agent-sdk-workshop. He wants only the account-intelligence agent to return fixed JSON fields while the other agents keep writing prose.

Structured outputs in the Python Claude Agent SDK return JSON validated against a schema, and the workshop's conceptual pattern makes that schema optional per breakout. With `AccountBriefing` as the dataclass describing the output, the breakout's `config.py` names the schema, and `_build_options()` in `agent_base.py` passes it on to `ClaudeAgentOptions`:

```python
# In config.py
OUTPUT_SCHEMA = AccountBriefing

# In agent_base.py (you'd add this block)
output_schema = getattr(config, "OUTPUT_SCHEMA", None)
if output_schema:
    # SDK API for structured output — check current docs for exact param name
    options_kwargs["output_schema"] = output_schema
```

Because `getattr` falls back to `None`, a config without `OUTPUT_SCHEMA` skips the block. The exact SDK parameter name may vary by version, so Omar must confirm it against current docs.